During live cooking demos, viewers want to type questions, and the chef's assistant sometimes needs to reply to just one person. The developer of the demo site has video working and now needs text messaging.

According to the partner-built Zoom plugin's reference for the Zoom Video SDK for Web, chat goes through a chat client from `client.getChatClient()`. Its `chat-on` event signals that chat is ready. `send()` reaches everyone, while `sendToUser()` sends a private message to one `userId`. Incoming messages arrive through `chat-on-message`, whose payload holds `message`, `sender` and `timestamp`.

```javascript
const chatClient = client.getChatClient();

chatClient.on('chat-on', () => {
  console.log('Chat is ready');
});

await chatClient.send('Hello, everyone!');
await chatClient.sendToUser(userId, 'Private message');

chatClient.on('chat-on-message', (payload) => {
  const { message, sender, timestamp } = payload;
  console.log(`${sender.name}: ${message}`);
});
```